**Triple Whale is one of the cybersecurity vendors in Anthropic's directory of Claude-based businesses, isn't it?**

No, Triple Whale is listed under Business intelligence. Anthropic's Powered by Claude directory, a curated list of businesses that use Claude, tags each company with categories, and Business intelligence is the only one attached to Triple Whale. Its listing describes it as "the agent-powered intelligence platform for faster, more confident decisions across your business." Companies in the same directory that do carry the Cybersecurity tag include Trail of Bits, Uptycs and Vanta.